The blaxel-cli skill is one of two skills in the Blaxel plugin on the Claude plugin marketplace. It manages Blaxel resources from the command line by using the `bl` CLI, Blaxel's command-line interface. Agents, sandboxes, jobs and MCP servers are the things it deploys. If the Blaxel CLI is not already present, the skill also installs it.